No second attempt after a refusal usually points to one of two setup mistakes in a Claude SDK client. Check the method first: is it a beta Messages method, for example `client.beta.messages.create`? Anything outside the beta namespace goes through unchanged. Then check the list of models to retry on, because a list with no entries switches retrying off entirely. The component that both checks concern is client-side fallback, the beta middleware that resends refused requests to models chosen by the developer.